**Merged projects and missing files**

A merged project, in Claude Desktop on third-party (3P), is one that the user merged into another project. If it's missing files because the export came from a version before 6.28899.2, a later import doesn't bring those files. The user instead copies the project's folder from the old device to the new one and adds the copied folder to the project that it was merged into. The copy must not replace a folder that has the same name on the new device.